Claude for Microsoft 365 Install is a plugin listed in the Claude marketplace on claude.com. It provisions direct cloud access for the Claude Office add-in, and it supports four routes for that access: Vertex AI, Bedrock, Azure AI Foundry, or an LLM gateway. The plugin's setup work also covers the add-in's customized manifest, Azure admin consent and per-user config.